An archery club's volunteer webmaster is asked to configure claude.ai so the secretary can get a membership spreadsheet and a printable rules handout. He sets aside an evening to hunt for plugins and write setup instructions.

The evening is free. Anthropic provides pre-built Agent Skills, packaged instructions and resources for common document tasks, covering PowerPoint, Excel, Word and PDF. On claude.ai these Skills are active when a user creates documents, and Claude uses them with no setup required. The secretary simply asks for the Excel file and the PDF.

Setup enters the picture in other cases. Teaching Claude the club's own scoring format would mean uploading a custom Skill as a zip file, on a Pro, Max, Ultra, Team or Enterprise plan with code execution enabled. Producing the files from the club's website through the Claude API would mean listing Skills in `container.skills` with the code execution tool.